**Network tab and Protocol tab in the MCP Inspector**

The **Network** and **Protocol** tabs are the MCP Inspector's two monitoring views. They divide what the modern era (revision 2026-07-28) added through SEP-2243 and SEP-2575: a standardized set of `Mcp-*` HTTP headers and a richer JSON-RPC error taxonomy. Network is the HTTP view, where mirrored `Mcp-*` headers are highlighted and sentinel values are decoded. Protocol is the JSON-RPC view, where each spec error renders distinctly rather than as a generic failure.